**Q: Started Claude Code with `--dangerously-skip-permissions` and still got a prompt on an `rm`. Wasn't it supposed to skip everything?**

That flag enables `bypassPermissions` mode, which skips most prompts but not all. Claude Code has a set of actions that no permission mode auto-approves, and by default each of them ends in a prompt or a denial even in `bypassPermissions`. The denies for `Remove-Item` in PowerShell apply in this mode too.

Two things loosen this for removals. In `bypassPermissions` mode you can turn off the prompt for dangerous `rm` commands, and the sandbox's auto-allow mode can approve some removals in inline scripts.